Room-status requests in a hotel housekeeping app go through Claude, which calls a Go function to check the floor list. The developer keeps the conversation in a `[]anthropic.MessageParam`, but the API's reply arrives as a different type and will not append.

The Claude Go SDK bridges the two with `resp.ToParam()`. A response is a `Message`, a history entry is a `MessageParam`, and this method converts the first into the second in a single call:

```go
messages = append(messages, resp.ToParam())
```

Placement matters in a manual tool loop. The line goes right after the error check on `client.Messages.New` and before any tool call in that reply is processed. The history then shows Claude's request for the floor list first, followed by the user message that carries the result.